**Q: What's the RULEBOOK.md file in the Claude Code Migration Kit for?**

It is a template for a "Translation Rulebook," the document that governs how code moves from a source language to a target language. You'll find it at `templates/RULEBOOK.md` in the GitHub repository anthropics/code-migration-kit-with-claude-code, a starter kit for large-scale language migrations with Claude Code.

One meta-rule decides what belongs in it: "if two agents could answer a question differently, the answer goes in this file." Its readers are the agents doing the migration work, meaning every implementer, reviewer and fixer, and each of them reads it before touching code. Skimming isn't enough, since the template says, "Read this whole document before writing any code."